"Can we see how the itinerary agent does on a different model, just once?" asks the product lead at a wedding planning service. Until now the developer has answered by cloning the agent, editing the clone, and forgetting to delete it. The agent lives on Claude Managed Agents.

Per-session overrides, added on June 30, 2026, fit this trial. When creating a session with `POST /v1/sessions`, the developer passes `agent` with this type, together with the replacement configuration:

```
type: "agent_with_overrides"
```

Five parts of the configuration could be replaced: the model, the system prompt, the tools, the MCP servers, and the skills. The replacement applied to that single session only. The agent itself was unchanged, so couples using the normal planning flow keep getting the original configuration while the product lead reviews the experimental run.